`anthropic_beta_bedrock_agent` is a data source in the Anthropic Terraform provider, installed from the source address `anthropics/anthropic`. It retrieves a Managed Agents `agent` on Amazon Bedrock. One argument is required: `agent_id`, a String holding the unique identifier of the agent to retrieve. The provider is in public beta, so breaking changes may require updates to a configuration.

```hcl
data "anthropic_beta_bedrock_agent" "example" {
  agent_id = "<agent ID>"
}
```